`is_path_allowed()` is an example name for a helper function that developers write to enforce roots, the local files and folders granted to a Model Context Protocol (MCP) server. It is a typical pattern for custom code, needed because the MCP SDK does not enforce root restrictions automatically. The helper does four things:

- It takes a requested file path.
- It gets the list of approved roots.
- It checks whether the path falls within one of those roots.
- It returns true or false for access permission.